A freelance operations consultant is helping a roofing client find sales opportunities that have gone quiet. He guesses at the internal name of the HubSpot property holding the most recent touch date, and his guess turns up nothing.

The reference file of the `crm-autopilot` skill, in Anthropic's Small Business plugin, addresses this. The skill detects stale deals by reading `notes_last_updated`. According to that file, `hubspot-fields.md`, this property is HubSpot's "Last Activity Date" on the deal object.

The file also warns about a name that sounds plausible: "There is no `hs_lastactivitydate` property — do not look for one". That instruction keeps the skill from searching for it. If the consultant wants to look at the same signal the skill relies on for his client's quiet deals, the property to read is `notes_last_updated`.